The `skills` array inside the `container` parameter of a Claude Messages API request can hold several Agent Skills at once. Agent Skills are folders of instructions, scripts and resources that extend Claude. Pre-built entries (`"type": "anthropic"`) and uploaded entries (`"type": "custom"`) can sit side by side, and the code execution tool must be included. In the Python SDK:

```python
client = anthropic.Anthropic()

response = client.messages.create(
    model="claude-opus-5-6",
    max_tokens=4096,
    container={
        "skills": [
            {"type": "anthropic", "skill_id": "xlsx", "version": "latest"},
            {"type": "anthropic", "skill_id": "pptx", "version": "latest"},
            {
                "type": "custom",
                "skill_id": "skill_01AbCdEfGhIjKlMnOpQrStUv",
                "version": "latest",
            },
        ]
    },
    messages=[
        {"role": "user", "content": "Analyze sales data and create a presentation"}
    ],
    tools=[{"type": "code_execution_20250825", "name": "code_execution"}],
)
```